A `compaction` block in the Claude beta Messages API is a content block, marked `type: "compaction"`, that holds a summary of previous context. The summary of the previously compacted content sits in its `content` field. Callers should round-trip these blocks, meaning that a block received in a response is included again in subsequent requests. Doing so maintains context across compaction boundaries.

```json
{
  "type": "compaction",
  "content": "SUMMARY_AS_RETURNED"
}
```